**Handing off a task in Claude Cowork**

Claude Cowork lets a person give Claude a complete task. The word for this is *delegation*: the person hands the whole job over, and Claude does the work. Claude works directly in three places while doing so:

- the files on the person's computer
- the tools that the person has connected
- the person's browser

Getting started with Claude Cowork comes down to three basics. The first is setup, which covers folder access and connectors. Folder access concerns the files on the computer, and connectors concern the connected tools. The second is delegating a first task. The third is reviewing Claude's plan.

That third basic follows from the way Claude Cowork operates. Because Claude works directly with files on the computer, a delegated task can change things on that machine. Claude Cowork lets the person review Claude's plan for the task before Claude makes those changes, so the person can see the intended approach ahead of its effects.

Consider someone whose project notes are scattered across a folder and who wants them reorganized. In Claude Cowork, this person sets up access to the folder, delegates the reorganization as one complete task, and reads Claude's plan before any changes are made on the machine.